**How to confirm effort support before building on Google Cloud**

Claude Models on Google Cloud comes in two forms, Anthropic managed and Google managed. Both support effort, the setting that controls how many tokens Claude spends on a response, but they differ in which APIs list it.

**Step 1: Name the API.** The Messages API takes `output_config.effort` on each request. Managed Agents takes `effort` on the agent's model object or in a session's model override.

**Step 2: Match the API to the form.** Claude Models on Google Cloud (Anthropic managed) lists effort for both APIs. Claude Models on Google Cloud (Google managed) lists it for the Messages API only.

**Step 3: Look up the model.** A single set of eighteen models covers both APIs on the Anthropic managed form and the Messages API on the Google managed form. Microsoft Foundry (hosted on Anthropic) uses this set for its Messages API too.

- Claude Opus 5.6, 5.5, 5, 4.8, 4.7, 4.6 and 4.5
- Claude Sonnet 5.6, 5.5, 5 and 4.6
- Claude Fable 5.2, 5.1 and 5
- Claude Mythos 5.2, 5.1 and 5
- Claude Haiku 5.5

**Step 4: Check any second platform for the agent.** Outside Google Cloud, Managed Agents lists effort on the Claude API, Amazon Bedrock and Claude Platform on AWS. Amazon Bedrock (bedrock-runtime) and both Microsoft Foundry hostings, on Anthropic and on Azure, have only a Messages API listing.

**Step 5: Compare model lists again.** Managed Agents on Amazon Bedrock covers seventeen models: the same seven Claude Opus versions, four Claude Sonnet versions and three Claude Fable versions shown above, Claude Haiku 5.5, and Claude Mythos 5.2 and 5.1. An agent built on Claude Mythos 5 is the one case that has an effort listing on the Anthropic managed form of Google Cloud and none for Managed Agents on Amazon Bedrock.